The navigation bar of the MCP Inspector, as laid out in version 1, appears once the inspector is connected to an MCP (Model Context Protocol) server. It offers sections such as Resources, Prompts and Tools. Clicking Tools leads to the server's available tools, where they can be viewed and tested. The inspector ships with the Python MCP SDK, whose `mcp dev` command now starts version 2.